Anthropic's Enterprise AI Transformation Guide says that successful AI transformation begins with a few clear pilot projects aligned to business objectives. A company should identify where AI delivers the greatest impact and justify the investment required. Each business function offers its own opportunities, depending on the company's current pain points and the potential for sustained improvement. The guide calls it key to find where AI can deliver meaningful improvement rather than attempting to transform everything simultaneously.